# Editor's markup: tightening the "Setup" part of a project README

A teammate drafted macOS setup text for a repository that uses Claude Managed Agents (beta) on the Claude API. Each draft line is followed by the requested change.

**Draft:** "Install the CLI with Homebrew. It is the only way on a Mac."

**Change:** Name the tool, the `ant` command-line interface, and give both common commands. Homebrew works on macOS:

```bash
brew install anthropics/tap/ant
```

So does the curl script, which our Linux and WSL contributors can run unchanged:

```bash
curl -fsSL https://platform.claude.com/install/ant.sh | sh
```

**Draft:** "Then log in."

**Change:** A prerequisite is missing. The reader needs a Claude Console account first, created or signed in to at https://platform.claude.com/. The sequence is account, CLI install, then this command:

```bash
ant auth login
```

**Draft:** "Type your details at the prompt."

**Change:** Describe what really happens. A browser opens. On the first sign-in the reader picks an organization, but only if they belong to more than one, and after that picks a workspace.

**Draft:** "From now on, everything uses your login."

**Change:** The statement needs its exception. The Claude SDK and `ant` pick up the signed-in credentials automatically only while the environment variable `ANTHROPIC_API_KEY` is unset. If a reader's shell already has that variable, neither tool falls back on the login automatically. Suggested wording: "After sign-in, the SDK and `ant` use your credentials automatically unless `ANTHROPIC_API_KEY` is set."